Two lawyers compare notes on reviewing a software subscription with Claude. One, working in-house, was never asked which file the work belonged to. The other was asked before anything began.

Both outcomes follow the saas-msa-review skill in the commercial-legal plugin of Anthropic's claude-for-legal repository. The skill tells Claude to check `## Matter workspaces` in the practice-level CLAUDE.md. If `Enabled` is `✗`, the default for in-house users, Claude uses practice-level context and the matter machinery stays invisible. If matter workspaces are enabled and no matter is active, Claude asks:

> "Which matter is this for? Run `/commercial-legal:matter-workspace switch <slug>` or say `practice-level`."

The second lawyer can answer by running that command with the matter's slug in place of `<slug>`, or by saying `practice-level`.